**Stopping or removing a background session**

Halting a Claude Code background session from agent view, the research-preview list behind `claude agents`, takes one keypress, and removing its row takes a repeat inside a two-second window. To keep the row, back out of the confirmation with `Esc`. A failed stop, such as when the background service is unresponsive, doesn't block removal: you get two more seconds to confirm, and the deletion terminates the process on its own. Both presses use `Ctrl+X`.